# Design note: access control for a document service on Claude Platform on AWS

**Context.** A document-generation service is leaving Amazon Bedrock for Claude Platform on AWS, the Anthropic-operated Claude API reached through an AWS account. The motivation is Agent Skills for PowerPoint, Excel, Word and PDF output, plus code execution in the sandbox that Anthropic manages. Operators also get quota visibility and usage analytics in the Claude Console and can take issues directly to Anthropic support. Access to new models and features is typically same-day, within the platform's feature limitations, and the `anthropic-beta` header opens more Claude API betas.

**Permission model.** Ordinary AWS IAM policies decide which API actions are permitted on which workspaces. Action names take the form `aws-external-anthropic:<Action>`.

**Baseline for the interactive role (SigV4).** This role starts from a real-time-only policy, with batch processing blocked:

| Effect | Actions | Resource |
| --- | --- | --- |
| Allow | `CreateInference`, `CountTokens`, `GetModel`, `ListModels`, `GetWorkspace` | `arn:aws:aws-external-anthropic:*:*:workspace/*` |
| Allow | `ListWorkspaces`, `sts:TagGetWebIdentityToken` | `*` |
| Allow, limited by condition to gateway calls naming an Anthropic audience | `sts:GetWebIdentityToken` | `*` |
| Deny | `CreateBatchInference`, `GetBatchInference`, `ListBatchInferences` | `*` |

Unprefixed names in the table take the `aws-external-anthropic:` prefix. The baseline covers only the operations listed.

**Consequence of the batch denial.** `GetBatchInference` authorizes two routes, batch metadata and batch results. With it denied, the role can read neither.

**Why the STS rows exist.** This is a custom policy, so it must supply both AWS STS actions on its own. A principal holding `AnthropicFullAccess`, `AnthropicLimitedAccess`, `AnthropicReadOnlyAccess` or administrator access would have them already.